**Choose file button for cloud environment setup scripts**

The Choose file button was added for Claude Code cloud sessions in version 2.1.310 (October 23, 2026). It loads a cloud environment's setup script from a file. That release also improved the session start checklist for cloud sessions, which began showing the output of the environment's setup script in a scrolling box.